`RTMS_SESSION_STATE` and `RTMS_STREAM_STATE` are two separate state enums in Zoom RTMS, one for the session and one for the stream. Both default to 0 `INACTIVE`, but their other numbers differ, according to the RTMS data types reference in the Zoom plugin for Claude (anthropics/knowledge-work-plugins). In the stream enum, `ACTIVE` means streaming and `INTERRUPTED` means a connection problem.

```
Value  RTMS_SESSION_STATE  RTMS_STREAM_STATE
0      INACTIVE            INACTIVE
1      INITIALIZE          ACTIVE
2      STARTED             INTERRUPTED
3      PAUSED              TERMINATING
4      RESUMED             TERMINATED
5      STOPPED             PAUSED
6      -                   RESUMED
```